What counts as a GREEN, YELLOW or RED NDA is decided per team and per side, in an entry named `NDA triage positions`. It sits under the sales-side or purchasing-side part of `## Playbook` in `~/.claude/plugins/config/claude-for-legal/commercial-legal/CLAUDE.md`. That entry is treated as authoritative, and Claude is instructed to read it before any triage begins, by the `nda-review` skill of the commercial-legal plugin in Anthropic's claude-for-legal GitHub repository.